**Q: Writing an on-call runbook. Need the list of reasons a Sign in with Claude refresh returns `invalid_grant`.**

For Sign in with Claude, which is in beta, list these possible causes:

- The user unlinked your app from their Claude account.
- The user clicked **Log out of all devices** on claude.ai.
- The refresh token expired.
- The refresh token was replaced. For example, a later sign-in with offline access (the approval that lets your app keep its access) ends the earlier tokens, so store only the user's newest refresh token.

The runbook action is the same in each case: treat the user as signed out and send them to sign in again with offline access. If your app keeps tokens on each device, let the user start that sign-in, because it ends their tokens on other devices.